**Automatic prompt caching**

Automatic prompt caching on the Claude API is switched on with a single top-level request field, `cache_control`, set to `{"type": "ephemeral"}`. The API then places the cache breakpoint, the marker for how much of the prompt to cache, on its own. On a later call, `usage.cache_read_input_tokens` in the response tells you whether the cache was read. With the Python `anthropic` SDK, where `request` is a dict of request parameters:

```python
request["cache_control"] = {"type": "ephemeral"}
response = client.messages.create(**request)
print(response.usage.cache_read_input_tokens)
```